**The `drop_block` eval run as a compaction baseline**

A `drop_block` eval run is the existing harness executed with `drop_block` set in the eval runner's configuration, never in production code. On Claude API models with preserved thinking, such as Claude Mythos 5.1, that value drops reasoning whose earlier history was edited, so the run shows what the current compaction scheme costs. The result may not justify a rewrite, and one should not be assumed. The run also supplies the before number for the `compact-2026-09-04` beta (on-demand compaction), whose append-only form is one more scheme to measure in the same way.